The beta Get Session (Amazon Bedrock) endpoint of the Claude API, `GET /anthropic/v1/sessions/{session_id}`, accepts two headers, and both are optional. `anthropic-version` takes a string, while `anthropic-beta` takes an array of `AnthropicBeta` values. Anthropic's example curl request for retrieving a Managed Agents session sets them this way:

```bash
-H 'anthropic-version: 2026-10-21' \
-H 'anthropic-beta: managed-agents-2026-04-01'
```